**Why an installed skill adds nothing to usage counts**

A skill can be installed, listed as available, preloaded into context, injected by a hook or opened as a plain file, and none of these registers as a use. What registers is an explicit activation: either the model invokes the skill or a user runs its slash command, and that invocation reads the skill's instructions into context. This rule governs usage counts such as `distinct_user_count` and `invocation_count` in Get Skill Usage, the Claude API analytics endpoint at `GET /v1/organizations/analytics/skills`. The endpoint serves Claude Enterprise organizations and needs the `read:analytics` scope on the API key.